**Four mistaken assumptions about Claude usage and cost reports**

Each claim below sounds plausible for the project and tag reports of Claude's usage and cost analytics API, which are in beta (header value `analytics-usage-cost-2026-08-24`). Each one is wrong.

*"A closed month never changes."* Usage that had a project at the moment it occurred does stay in that project. Usage that had none, and that dates from before December 15, 2026 (UTC), is less settled. A past month's split by project can be calculated again, and that usage can then enter a project for the first time, switch to another project, or land in the rows with no project.

*"Tags use up my five dimensions."* The API allows five dimensions in `group_by`, and `claude_project_id` counts toward them, but tags don't. Tags have a separate limit of five. Project tags (`tags.claude_project[<key>]`) and chat and session tags (`tags.claude_apps[<key>]`) share that limit, so three of one kind and three of the other is too many.

*"Upgrading a project always splits its tag total."* An upgrade of a classic project creates a project with a `chan_` ID next to the existing `claude_proj_` ID. When the upgrade copies the classic project's tags, a report by project tag shows the usage of both IDs under one tag value. That lasts until a tag changes on either ID.

*"A parent organization's key can make any project grouping that a child key can."* A parent key reports across child organizations, but its grouping by `claude_project_id` is confined to the first row of the grouping limits. The bucket width must be `1d` or unset, the range can't exceed 31 days, and `group_by[]` can't add another dimension such as `model`. Breaking a grouping limit returns a `400` error.